An IT generalist named Aiko is hunting through the Claude Tag admin console. Claude Tag is Claude working in her company's Slack channels, and she wants to make it quieter in one busy channel, but the control isn't on the workspace's page where she looked first.

The pages differ by scope, meaning the organization-wide Slack root, a workspace or a channel. All of them have two tabs, General and Advanced, and General carries the enable switch and the instructions. Beyond that:

- Workspace and channel pages add `Model` to the General tab.
- Channel pages also add `How Claude participates` there.

So Aiko needs the channel's own page, on its General tab. One plan difference applies to the enable switch: Team plan organizations usually see a single switch on the Slack page and none per scope.